**Design note: how Claude Code skills keep context use low**

Context is the material that Claude has loaded while it works. A skill in Claude Code is a packaged procedure stored in a folder, and its parts enter context at different times or not at all. That arrangement shapes how a skill should be written.

**Before the skill is needed.** Only the description loads. A project can therefore hold a skill for every procedure that it repeats at little cost, since unused skills contribute just their descriptions.

**The main file.** SKILL.md holds the procedure, and it should remain lean. Its job is to describe what to do.

**Detail on demand.** Longer explanations go in a `reference.md` beside SKILL.md, and SKILL.md links to it. Claude reads the reference file only when the task calls for that depth.

**Tools that run.** A script in the skill folder is executed by Claude, and its contents are not loaded into context. A verification skill, which checks Claude's finished changes, can ship a `check.sh` that runs all of its checks this way.

| Part of the skill | How Claude uses it |
|---|---|
| Description | In context before the skill is needed |
| `reference.md` | Read only when that depth is needed |
| Script such as `check.sh` | Executed, contents not loaded |

For a skill author, the practical consequence is a split of material. Heavy content, meaning long explanations and executable scripts, moves into side files, and SKILL.md keeps the short statement of the steps.